# Onboarding conversation: levels and credentials in Claude Tag

A new admin is learning the Claude Tag API (beta, Claude Enterprise organizations only). Their channels use environments that Anthropic hosts.

**New admin:** Several Bundles have entries for one host. Which counts?

**Mentor:** Agent Proxy goes from narrow to wide: Bundles on the Slack channel, including ones a claude.ai rule applies across many channels, then the channel's workspace, then our Slack defaults covering every workspace, then wider attachments like the organization. The first level with a matching domain entry or Bundle credential ends the search.

**New admin:** So a channel's allow entry hides an organization credential?

**Mentor:** Usually not. That's one of three exceptions: an allowed request usually still picks up a matching credential from a wider level. But a channel with channel-only access can't use credentials from its workspace or wider.

**New admin:** Then a request could go out unauthenticated?

**Mentor:** In some channels, yes, including channel-only ones. When both an allow entry and a credential match, the request can leave without the credential. Don't add an allow entry where a credential already matches.

**New admin:** And the remaining exception?

**Mentor:** Entries with `read_only` set to `true` can have a priority that the API doesn't show.

**New admin:** If I block `api.example.com` in a workspace Bundle, am I finished?

**Mentor:** No, a Bundle attached to a channel can still allow it. Go through every Bundle's credentials and allow entries, `*` and `*.example.com` included. Check each channel's environment, and look at each channel's own Bundle in claude.ai, because the API can't read that one.